A screenwriting tool built on Claude Fable 5.1 offers a slider for how much work Claude puts in. Each move of the slider edits the top-level effort value on the next request. Writers report that deep into a session, the slider sometimes seems to make little difference.

On Claude Fable 5.1, a top-level change between requests steers the model less reliably than per-message effort does. The earlier replies in the conversation were written at the previous level, and Claude Fable 5.1 tends to stay consistent with them.

Per-message effort, in beta on the Claude API, is the better fit for the slider. The tool leaves the top-level value alone, sends the `mid-conversation-output-config-2026-07-01` beta header, and appends a message such as:

```python
{"role": "system", "content": [], "output_config": {"effort": "high"}}
```

This approach also keeps the cached prefix matching.